# Handover memo: running our refusal fallback on more than one platform

You are inheriting the Python module that retries refused Claude requests with fallback credit, a beta feature that bills a retry on another model at cache read prices (which depend on the model) when it carries the refusal's token.

**Where it is offered.** Availability is beta on all of these: the Claude API, Amazon Bedrock, Amazon Bedrock (bedrock-runtime), Claude Platform on AWS, Claude Models on Google Cloud (Anthropic managed), Claude Models on Google Cloud (Google managed) and Microsoft Foundry. Amazon Bedrock and the Google managed offering have no workspaces, so they bind the token to your caller identity.

**How requests go out.** On the Claude API, one call serves the first request and every retry:

```python
client = anthropic.Anthropic()

def send(model, messages, token=None):
    return client.beta.messages.create(
        model=model,
        max_tokens=1024,
        cache_control={"type": "ephemeral"},
        messages=messages,
        fallback_credit_token=token or anthropic.omit,
        betas=["fallback-credit-2026-07-01"],
    )
```

Keep `anthropic.omit`, because it drops the `fallback_credit_token` parameter whenever there is no token to send.

**Fields that may be absent.** Some cloud platforms can leave `fallback_has_prefill_claim` out of a refusal's `stop_details`. The module therefore tries to continue the partial response unless the flag is explicitly `false`, tested with `is not False`.

A refusal can also arrive with no `fallback_credit_token`. Both token-bearing retries, the continuation and the unchanged resend, are then skipped. What remains is a plain resend to the fallback model at the normal price, and the module sends it only when the refused content has no `server_tool_use` or `mcp_tool_use` blocks. With those blocks and no token, it sends no retry, since one would run the server tools again.